What should the user turn say when a request to the Claude Messages API exists only to fill the prompt cache? Almost anything will do. With `max_tokens: 0`, the turn is read into the model and never answered, so a word such as `"warmup"` is enough. The one condition is that the string contain something other than whitespace. This stand-in turn is the placeholder user message of a cache pre-warm request.